A review brief is an artifact that the Claude Code team sometimes has Claude build to explain a batch of changes posted for review. It introduces those changes from first principles, written for a reviewer who often has little or no context. Kevin Martin's December 16, 2026 article counts it as ephemeral, meaning short-lived: once that batch of changes merges, the artifact is discarded.